**Finding a path away from a pile of shell scripts**

Sadia maintains a Claude Code plugin for her agency's web team. Its safety checks live in several shell scripts, and each new rule means another fragile string match. She wants written guidance on replacing them with something easier to keep up.

That guidance is the migration reference in the hook-development skill of the plugin-dev toolkit. It sits in the GitHub repository anthropics/claude-plugins-official at `plugins/plugin-dev/skills/hook-development/references/migration.md`, under the title "Migrating from Basic to Advanced Hooks". It shows how to move plugin hooks from basic command hooks, which run a script, to advanced prompt-based hooks, which give a language model written criteria. The stated goal is better maintainability and flexibility. Sadia can start with its two before-and-after examples, one for Bash command validation and one for file write validation.